**Q: I assumed a Claude batch in Rust was just a list of my usual `MessageCreateParams`. Is that right?**

No. For the Message Batches API in the Claude API Rust SDK, each request's parameters are a `BatchCreateRequestParams`, a different type from `MessageCreateParams`. It has its own builder, where you set the model, the messages and the output token limit:

```rust
use anthropic::types::messages::batches::BatchCreateRequestParams;

let params = BatchCreateRequestParams::builder()
    .model("claude-opus-5-6")
    .messages([MessageParam::user("Summarize Hamlet")])
    .max_tokens(16000)
    .build();
```

If you have a helper function that produces `MessageCreateParams`, write a batch counterpart that returns `BatchCreateRequestParams` and call it once for every prompt that goes into the batch.